**Habit of mine: always add `--since` to keep log output short. Any reason not to when checking whether a Claude Enterprise MCP tunnel is full?**

There is, so drop the flag for this check. A tunnel client that's refused at the tunnel's client limit writes `relay reports this tunnel at capacity` only during about the first minute of its wait. After that you see just the repeated `relay authenticated`, so a recent-only window can hide the one line that you need.

Read the tunnel client's log without `--since` and search for the capacity line. On Helm, check its age against the pod's state before acting: an older capacity line from a pod that shows `2/2` under `READY` needs no action. Otherwise, stop an unneeded tunnel client to get below the limit.